Writing an integration first and finding a missing feature later is avoidable by confirming availability on the target platform at the start, whether that is Claude Platform on AWS, Microsoft Foundry, Google Cloud Vertex AI or Amazon Bedrock. Take `inference_geo`, which is not supported on Foundry, Vertex AI or Bedrock. When the check turns up a gap like that, either solve the need with a different approach or use the first-party Claude API surface.